`stop_reason`, delivered in the `message_delta` event of a Claude Messages API stream, differs between two tool examples that Anthropic provides. With web search on Claude Opus 5.6 it is `"end_turn"`: the search call, its results and the final answer all sat between one `message_start` and one `message_stop`. With a custom `get_weather` tool on Claude Opus 5 it is `"tool_use"`, and that stream finished right after the tool call's input, with no weather result in the response.